Desktop extensions are a capability supported by the Claude desktop app. They are locally installed, meaning they are set up on the user's own computer. Through them, Claude gets access to three kinds of local resources: the user's local file systems, their browsers, and their native applications.